Before merging, a tech lead called Oluwaseun wants each pull request measured against his team's own list of rules, with a clear pass or fail for every item. The example `pr-check` skill in the claude-code-setup plugin's skills reference does this with a project-specific `checklist.md` stored beside `SKILL.md`:

```yaml
---
name: pr-check
description: Review PR against project checklist
disable-model-invocation: true
context: fork
---

## PR Context
- Diff: !`gh pr diff`
- Description: !`gh pr view`

Review against [checklist.md](checklist.md).

For each item, mark ✅ or ❌ with explanation.
```

The setting `disable-model-invocation: true` lets only the user start the skill, and `context: fork` runs it in an isolated subagent. The two lines with an exclamation mark and backticks inject live command output: `gh pr diff` supplies the diff and `gh pr view` supplies the description. Claude is then told to mark each checklist item ✅ or ❌ and explain why.